**Can I read the tool arguments from the first event of a streamed `tool_use` block and skip the rest?**

No. In a streamed Claude Messages API response, the `content_block_start` event for a `tool_use` block carries `input: {}`, an empty object. It is only a placeholder that marks the block's slot in the content array, so it tells you nothing about what Claude is passing to the tool.

The arguments come afterward, in a series of `input_json_delta` events, each holding a string fragment in `partial_json`. Joining those strings builds the real value. The difference in type, an object at the start and strings in the deltas, is intentional. With `eager_input_streaming` on, the joined string might not be valid JSON, so guard the parse.